A developer's script calls Claude Code, and she notices it picking up her personal setup and the repository's instruction files, none of which the job needs. She has considered moving those files aside before every run.

The `--bare` flag of Claude Code does this cleanly. It skips your hooks, skills, MCP servers, and `CLAUDE.md` files from both the repo and your home directory.

```bash
claude --bare -p "List the TODO comments in src."
```

Authentication changes in bare mode, because it doesn't use the claude.ai login. She has to supply credentials in one of three ways: set the `ANTHROPIC_API_KEY` environment variable, pass an `apiKeyHelper` in the file given to `--settings`, or use her cloud provider's credentials. Being logged in to claude.ai on that machine is not enough for this command.